**Code and documentation summaries, 50% faster**

Summaries of code or documentation were generated 50% faster with Claude than with the other models one Anthropic customer tested. The number comes from real-world usage data, which is how that customer tracks what Claude contributes. It appears in the case study Anthropic published about the AI coding assistant Tabnine, where the one Claude version mentioned by name is Claude 3.5 Sonnet.